A veterinary clinic's booking app, written in Ruby on Rails, is getting a feature that lets Claude read the PDF care sheets handed to pet owners. Before writing any code, the developer wants to know whether sending files to Claude needs a special opt-in flag on each request.

It does not. The Files API, the part of the Claude API that accepts uploaded files and gives each one an ID for use in messages, is out of beta. In the Anthropic Ruby SDK it is called through `client.files`, with no beta header. The one condition is the SDK version, which must be 1.64.0 or later, so the developer checks the installed version first. With `client` as the SDK client, the first call looks like this:

```ruby
require "pathname"

file = client.files.upload(
  file: Anthropic::FilePart.new(Pathname("care-sheet.pdf"), content_type: "application/pdf")
)
```